**Create key** is the button on the Claude Console's API keys page that starts a new Developer API key. If it is missing or disabled, or if the Console says you don't have permission, ask an organization admin. The admin has three remedies: changing your role, adjusting the key creation settings, or creating a service account key for your workload.